**Q: Are projects covered by the BAA in Claude Enterprise? Some of our members see projects in more than one Claude product, and I'm not sure that they all count.**

They don't all count. Under Anthropic's Business Associate Agreement (BAA), Projects in Claude Enterprise are eligible only when they are projects in chat. Projects in other products are not covered, and that remains true even if members of your organization can access them. Availability in your organization therefore doesn't tell you whether a project is covered; the product it belongs to does. Chat projects also depend on the Primary Owner having activated HIPAA compliance under "Data and privacy" in organization settings and accepted the BAA.